Leaving Claude Opus 4.6 behind, a developer of a school-district bus-routing portal asks whether another Opus model is the only destination. The portal mixes high-volume message sorting with occasional long planning reports, and the budget is tight.

Alongside Claude Opus 5.6, the current Claude lineup has three other models:

| Model | Input / output per million tokens | Thinking | Knowledge cutoff |
| :-- | :-- | :-- | :-- |
| Claude Fable 5.2 | $8 / $40 | Adaptive (always on) | June 2026 |
| Claude Sonnet 5.6 | $2 / $10 | Adaptive (always on) | October 2026 |
| Claude Haiku 5.5 | From $0.10 / $0.50 | Adaptive | June 2026 |

All three offer a 1M-token context window and 128K max output, so those limits do not separate them. Adaptive thinking lets the model decide how much to think. The Claude Haiku 5.5 figures are starting prices, so the full price list should be checked before budgeting.